Sending an email or creating a calendar event notifies other people, and for that reason users are told to review both actions before approving them when Claude performs them in a Titan business email account. They belong to a longer set of changes Claude can make there: replying to mail, adding invites to the events it creates, creating and completing tasks, creating folders and labels, setting up mail filter rules, and labeling messages. The warning appears in the Claude marketplace listing for Titan Email, whose Titan MCP integration provides these actions.